`index` is a field shared by all three block-level events of a Claude Messages API stream: `content_block_start`, `content_block_delta` and `content_block_stop`. In the lines below its value is 0 throughout. The start event introduces a text block whose `text` is still an empty string, and the words follow in delta events whose `delta` object has the type `text_delta`.

```
data: {"type":"content_block_start","index":0,"content_block":{"type":"text","text":""}}
data: {"type":"content_block_delta","index":0,"delta":{"type":"text_delta","text":"Hello"}}
data: {"type":"content_block_stop","index":0}
```